**Q: Who's allowed to hook GitLab up to Claude for plugin syncing? Also, our project is public. Problem?**

Only someone with the Owner or Primary Owner role in your Claude Team or Enterprise organization can add a GitLab configuration, the saved connection (hostname and access token) that Claude uses to sync an organization plugin marketplace from GitLab. This GitLab support is in beta. Whether a public project is a problem depends on where it's hosted. A marketplace project on gitlab.com has to be private or internal, so a public one there won't qualify until you change its visibility. A project on a self-managed GitLab instance can have any visibility, public included.